Anthropic's single agent loop design, in which one model works in one context window, handles planning inside that context. The model writes its plan on the first turn and revises it as tool results arrive. Anthropic's October 2026 article on folding subagents into the main agent loop calls this the main change from an orchestrator with specialist agents: the planner and the executor are the same model, so the plan can change mid-turn. Anthropic adds that holding everything the agent has learned in one context helps toward an agent that understands a user's high-level goals and acts on their behalf.